Three things decide how many tokens a piece of text becomes on the Claude API: the tokenizer of the model reading it, the language it is written in, and the kind of content it holds. Since a token is simply a piece of text as a model processes it, a count obtained for one model may not hold for another. The way to get the figure for the model you plan to call is Token counting, run with that model's ID.